Async tools are illustrated by Anthropic with a request that has two unrelated parts: run a 20-minute test suite and write release notes. The application tells Claude that the tests are still running, and Claude turns to the release notes rather than waiting. Once the tests finish, the application sends the results, and Claude can look into any failures. Async tools launched on December 9, 2026 on Claude Opus 4.8 and newer models.